**Will the agent have to redo its setup after a pause?**

Within 30 days of the sandbox's creation, it won't. Packages that a Claude Managed Agents (beta) agent installed, files that it wrote, and the rest of the filesystem are all available when the idle session resumes. They carry over because the service saves the complete sandbox state at the moment the session goes idle, and that saved state is called the checkpoint. Past the 30-day mark, the sandbox state is no longer preserved. Earlier messages follow a separate rule: the conversation history lasts until the session is deleted.